The visibility dropdown in a Claude chat's "Share" menu is the control for unsharing that chat. Navigate to the "Share" menu, click the visibility dropdown, and change the chat from "Public" to "Private". Making this change disables the direct link that had let people view the chat snapshot, meaning the messages sent before the chat was shared.